The saas-msa-review skill in Anthropic's commercial-legal plugin applies the team's playbook positions from the commercial-legal CLAUDE.md config file, and those positions assume the governing law recorded there. The skill therefore tells Claude to flag an agreement that picks a different governing law. The same flag applies when a deal spans jurisdictions with statutory overrides, such as one involving EU-based users or California consumers, because the analysis may not transfer as written.